An administrator may want no installed Claude Code mod to run at all, or may want only the organization's own mods to run. A mod is a plugin whose code runs inside Claude Code. The two policies differ in what gets installed: the first enables no plugin containing a mod and leaves hooks in settings files alone, while the second installs the organization's mods in the way that makes them count as its own. Both depend on one managed settings option of the built-in guard, placed under `pluginConfigs` and keyed by `cc-plugin-sec-default@builtin`: `allowManagedModsOnly`.